Only someone holding the Billing or Admin role in a customer's Claude organization can agree to let a vendor's OAuth app charge that organization. They reach Claude's approval page through the "Link your Claude organization" button in the vendor's product, approve the app there, and can optionally limit it with a monthly spend cap. On the vendor's side, a record called a user profile represents that customer. These steps make up customer setup for Linked billing, a beta feature of Claude Platform OAuth.